When a soil analysis finally finishes, a farm-advice app appends the lab's report to the system prompt so that Claude "definitely sees it". Weather-service text gets pasted into ordinary user text in the same spirit.

Both habits should go. Async tools on the Claude Messages API give a late report a proper place: answer the call with a `tool_result` block whose `status` is `"running"`, declare the wait tool in `tools`, and send a second `tool_result` for the same call once the report is ready. Tool output belongs inside `tool_result` blocks rather than `system` prompts or plain user `text` blocks.

The app should also treat all tool output as untrusted. That covers first results, late results such as the lab report, and whatever any other tool returns while a call is running. This lowers the risk of prompt injection, where outside text tries to redirect Claude, but doesn't remove it.